# Design note: routing linked billing refusals to the right fix

Our service bills Claude API requests to customers through linked billing (beta), where each customer links a Claude organization to one of our OAuth app's user profiles. These rules decide what the error router does.

**No automatic relink prompt for `403 user_profile_not_billable`.** The ordered causes are our credential, operator-only authentication being off, the customer's organization, and something visible only to Anthropic. A fresh link to the same organization addresses just the authentication setting's case.

**Token path first.** If operator-only authentication is turned off, our service account by itself can't bill a customer, whatever the **Linked** label shows. The router resends with the customer's access token and refreshes the OAuth tokens when that token has expired. It prompts for a new link in two situations: we have no refresh token, or the refresh answers `invalid_grant`.

**No self-pay fallback on `403 linked_billing_required`.** This code says that Anthropic has limited the organization to billing customers, so `bill_to: "self"` fails. The router verifies that the request sets `bill_to: "user_profile"` in `billing_policy` or carries a customer's access token. It also flags a profile whose `access_type` isn't `passthrough`. After an update with `"access_type": "passthrough"`, we expect a delay of about 10 minutes.

**Endpoint differences.** Only `/v1/messages` sends these codes, in `error.details.error_code`. On `/v1/chat/completions` we match the HTTP status and `error.code`, and since the `403` errors look alike there, every fitting rule applies. A streamed chat completion cut by `linked_organization_billing_unavailable` keeps its `200` status. We detect it from the final `data:` line, an OpenAI error object with `billing_error` in `error.code`, which has no `[DONE]` after it.

**Logging.** Each refusal stores the full `error.message` and the request ID.